**Message threads in the Anthropic TypeScript Foundry SDK**

Message threads gained API support in the Anthropic Foundry SDK for TypeScript with version 1.1.0, released on 2026-10-22. It was the single feature in that version. The release came one day after 1.0.0, which on 2026-10-21 had added support for API version `2026-10-21` as a breaking change. The SDK lives in `packages/foundry-sdk` of `anthropics/anthropic-sdk-typescript`.